**Where to draw the boundary around a skill**

Running a database query and formatting what comes back can reasonably belong together. Adding database administration on top probably overloads the package. The judgment resembles the one a programmer makes about the responsibility of a single function: keep one piece of work together, and make sure it combines cleanly with its neighbors. For Agent Skills, that principle is called designing coherent units.